Picture a Claude Enterprise MCP tunnel served by two installs of the tunnel stack, one on Helm and one on Docker Compose, both holding the same credential. If an Owner revokes that credential after only the Helm install has moved to its successor, the Docker Compose install disconnects. To avoid that, get the new credential created, switch both installs, and ask an Owner or Primary Owner for revocation only when neither uses the old one. The credential is called the connect token, and this create, switch, revoke sequence is how a token that hasn't leaked is replaced.